**I assumed I could run the Zoom plugin's `rivet-sdk` skill myself, like a slash command in Claude. Is that how it works?**

No. In the partner-built Zoom plugin for Claude (anthropics/knowledge-work-plugins), the `rivet-sdk` skill is marked `user-invocable: false` and serves as background reference on Zoom Rivet. Its frontmatter lists ten triggers:

```yaml
user-invocable: false
triggers:
  - "rivet"
  - "zoom rivet"
  - "@zoom/rivet"
  - "rivet javascript"
  - "rivet sdk"
  - "rivet webhook"
  - "rivet oauth"
  - "rivet lambda"
  - "rivet team chat"
  - "rivet chatbot"
```

The plugin's explicit slash workflows, such as `/start` and `/setup-zoom-oauth`, are separate skills that you do invoke directly.